**Q: When clean-data-xls applies fixes, does it do everything in one pass, or do I get checkpoints along the way?**

You get checkpoints. The clean-data-xls skill, from the financial-analysis plugin in Anthropic's anthropics/financial-services repository, applies fixes by category in a set order: whitespace, then casing, then number conversion, then dates, then deduplication. After each category, it tells Claude to show you a sample of what changed and get your confirmation before moving to the next one. Casing fixes, for example, wait until you have approved the whitespace sample. The skill also tells Claude to report a before/after summary of what changed in the spreadsheet.